Imagine a test case in a Claude app eval that hits a harness error twice across restarts and then succeeds. Two error rows exist for its `(case, rep)` key, one for each failed attempt, and neither is removed. The successful row in `results.jsonl` takes precedence over both. This follows from the append-only design of the errors sidecar, `errors.jsonl`, which only gains lines when a run resumes.